**`BetaToolRunner.done()`**

`done()` is a method of `BetaToolRunner`, the object that the beta `toolRunner()` method returns in the Anthropic TypeScript SDK. It waits for the conversation to complete and returns the final message. The pattern has two steps: consume the runner's iterator with a `for await` loop first, then await `runner.done()`. The related method `runUntilDone()` differs in that it eagerly reads the stream.

```ts
// Start consuming the iterator
for await (const message of runner) {
  console.log('Message:', message);
}

// Wait for completion
const finalMessage = await runner.done();
```